`clientId` is the required attribute of the `inferenceIdpOidc` object, which describes an organization's OpenID Connect identity provider to Claude Desktop on third-party (3P) since version 2.7032.0. It is a string, and its value is the OAuth client ID of the desktop app registration at your identity provider. That registration is a public client that uses PKCE. The object applies when `inferenceCredentialKind` is `external-idp`.